**Finding out on your phone that Claude Code is done or waiting**

After leaving a long Claude Code task running on your computer, you may want to know when it completes or when Claude is waiting on a choice only you can make. Both moments can produce an alert on your phone, as long as Remote Control is active for the local session. Asking for an alert yourself works too, by writing something like `notify me when the tests finish` in the prompt. These alerts are Remote Control's mobile push notifications.